When a Claude model offers no adaptive thinking, as with Claude Haiku 4.5, a developer can still request thinking by giving it a fixed token budget. The budget goes in `budget_tokens`, the thinking type is `"enabled"`, and Claude Platform calls the feature extended thinking. Its status is deprecated, and code that uses it is meant to move to adaptive thinking and effort. The two features share one set of rules for billing, streaming, display, and thinking blocks.